A shipbuilder's internal tools developer inherits a Python script written for a Claude Console organization. It invites users, adds them to workspaces and deactivates old API keys. The shipbuilder is a Claude Enterprise (claude.ai) organization, and she needs to know how much of the script carries over.

The credential changes first. Claude Enterprise organizations call the Admin API with an Enterprise Admin API key, which is created in claude.ai.

Coverage is narrower too. Of the core Admin API resources, only members, invites and organization info (`/v1/organizations/me`) apply to Enterprise. The workspace, workspace member, API key, service account, federation issuer and federation rule endpoints do not, so those parts of the script should be dropped. Role values need review as well, because Enterprise has a different set of roles, including owners and a primary owner.